**Precedence of `--profile` over credential variables**

The `--profile` flag names the profile that one `ant` command should use. It is global, so it applies across the endpoints of this Claude API CLI.

```bash
ant models list --profile staging
```

Here `staging` stands for a profile name. With the latest version of `ant`, the flag wins over two environment variables, `ANTHROPIC_API_KEY` and `ANTHROPIC_AUTH_TOKEN`, when either is set. That ordering is tied to the latest version, so a script that depends on it should run an up-to-date `ant`.